Users of Claude Desktop on 3P may have to approve certain Microsoft Foundry settings before they take effect. This happens when a bootstrap server supplies them and the server's address was not set by machine-scoped device management, a default that `trustBootstrapDelivery` can override. No approval is involved when the settings come from the Enterprise Admin Console, the local configuration file or an MDM profile. The Foundry settings under this consent rule are the resource name, base URL, tenant ID and client ID: `inferenceFoundryResource`, `inferenceFoundryBaseUrl`, `inferenceFoundryTenantId` and `inferenceFoundryClientId`.